**Where the TypeScript MCP weather server gets its data**

Alerts and forecasts in the TypeScript Model Context Protocol (MCP) weather server quickstart come from the National Weather Service API at `https://api.weather.gov`. Each request to it includes two headers: `Accept: "application/geo+json"`, and a `User-Agent` of `weather-app/1.0`. The header object refers to a constant for the second value, written as `"User-Agent": USER_AGENT`. In `src/index.ts`, the address and the user agent string are stored under these names:

```typescript
const NWS_API_BASE = "https://api.weather.gov";
const USER_AGENT = "weather-app/1.0";
```